# Reviewing a draft summary of Claude Enterprise BAA coverage

A colleague drafted four statements about Anthropic's Business Associate Agreement (BAA) for Claude Enterprise. Each one overreaches, and the review comments correct them.

> "Our company accepted the BAA, so both of our Claude organizations are covered."

The BAA covers only the single organization that accepted it. Acceptance in one does not extend to the other.

> "The agreement applies to every Anthropic feature we can open."

Access does not imply coverage. The BAA excludes features such as Claude Console and Cowork in the cloud, along with features currently in beta such as Claude in Office, Claude Design, Claude Slides, and Claude Docs.

> "Projects and artifacts are covered wherever they appear."

Both are Eligible Services (covered ones) in chat only, and only under BAA versions accepted after 12/2/25. Projects in other products are left out. So are published artifact pages and artifacts in Cowork (local mode) or Code (local mode), where local mode means a session on a member's own computer. These exclusions hold even when the items are accessible in the organization.

> "Cowork in Claude Desktop was covered as soon as we accepted."

Coverage needs more. Cowork in Claude Desktop is covered under BAA versions accepted after 12/2/25 when the HIPAA configuration is applied to Claude Code (local mode) and Cowork (local mode). An organization lacking that configuration can use it, uncovered.